**One stored report, many questions**

Several Messages API calls about the same PDF don't each need a copy of it. After a single upload to the Claude Files API, every call can pair a new instruction in a `text` block with a `document` block that points at the stored file. The pointer is `file_id`, and its value is the `id` that the upload returned. With the Python SDK:

```python
content = [
    {"type": "text", "text": "Please summarize this document for me."},
    {"type": "document", "source": {"type": "file", "file_id": file_id}},
]

response = client.messages.create(
    model="claude-opus-5-6",
    max_tokens=1024,
    messages=[{"role": "user", "content": content}],
)
print(response)
```

Keep these IDs server-side: a user-supplied ID could expose a file that another user uploaded.